After `go get github.com/anthropics/anthropic-sdk-go/v2`, a Go developer already has what is needed to build a client for Claude Platform on AWS. Adding `/aws` to that module path gives the import, written as `import anthropicaws "github.com/anthropics/anthropic-sdk-go/v2/aws"`. The constructor exposed there, which accepts a context and a config struct, is `anthropicaws.NewClient(ctx, anthropicaws.ClientConfig{})`.